**Q: I've used the advisor on the Messages API. For Claude Managed Agents, do I just add the same `advisor_20260301` tool definition?**

No. Managed Agents treats the advisor, a model consulted for strategic guidance, as part of the agent's configuration instead of as a tool definition. Set `advisor` inside the agent's `multiagent` block, giving it the type `enabled` and a model:

```json
{
  "multiagent": {
    "advisor": {"type": "enabled", "model": "claude-opus-5-5"}
  }
}
```

Once that is set, the session's primary thread can consult the named model mid-turn. Advisor support on Managed Agents is in beta on the Claude API and on Claude Platform on AWS.